**Tools that read the Claude Code screen: ⏵⏵ and ►►**

A tool that reads Claude Code's screen and looks for ⏵⏵ should also recognize ►►, and the reverse. Both pairs are the footer's mode arrows. Windows and Linux switched from the first pair to the second on January 5, 2027, with Claude Code 2.1.359, which is the reason for handling either one.